**Q: Our Zoom-based video app pegs the CPU and freezes once a bunch of people join. Any guidance on how to render all those participants?**

The Zoom plugin for Claude (partner-built, in anthropics/knowledge-work-plugins) gives rendering best practices for the Zoom Video SDK for Web, and says they come up repeatedly in forum threads about high CPU, freezing and Safari/Firefox rendering. It recommends one rendering pipeline or control for everyone, rather than an independent renderer for each participant. It also advises adding videos incrementally while you measure CPU and GPU usage. Finally, it suggests considering lower-quality subscriptions for participants who are not the active speaker.